A game studio is choosing a Claude model for a story-writing tool. Writers alternate quick dialogue tweaks with deep plot revisions in one long session, so the studio needs to adjust how hard the model works without losing the cached conversation.

The Claude API feature for this is per-message effort: a `role: "system"` message with `content: []` and `output_config: {effort: ...}`, sent under the beta `mid-conversation-output-config-2026-07-01`. It changes effort for later turns and avoids the messages-cache invalidation caused by changing top-level `effort`.

These models support it:

- Claude Fable 5.2 and Claude Fable 5.1
- Claude Mythos 5.2 and Claude Mythos 5.1
- Claude Opus 5, Claude Opus 5.5 and Claude Opus 5.6
- Claude Sonnet 5.5 and Claude Sonnet 5.6
- Claude Haiku 5.5 with thinking on

If the studio picks Claude Haiku 5.5, it has to turn thinking on. It should also check availability on its platform.